A vendor of asset inventory software gave Kwame, an organization owner at a school district, one access token and told him to send it with every call. There are no individual logins. He needs Claude to present that token for all his staff.

For a Claude for Government connector, a link between Claude and a service's Model Context Protocol (MCP) server, the matching **Authentication** option is **Header (shared secret)**. It sends a fixed header, such as an authorization token, with every request. Kwame opens **Settings > Config**, opens the **Connectors** card, clicks **Add connector**, chooses this option and enters the header that the vendor specified. The value is stored securely and shown as `••••` after he saves. The masking does not mean that the token stays with the administrator: each member's app receives the value, so it goes to everyone the connector is delivered to.